Priya is automating a weekly report for her operations team, and one line should name the storage locations approved for safeguards data. So far she has been asking an admin over chat each Monday.

She can read it from the Compliance API instead. `GET /v1/compliance/activities` returns `org_workspace_policy_updated` activities when the organization updates its Workspace Policy. If the activity's `safeguards_storage` field has the type `required_specific`, a Workspace that retains inference data must keep safeguards data in listed External Storage or in storage bound to its user profile. The listed storage appears in `safeguards_storage.external_storage_ids`, an optional array of strings: the tagged IDs, in order, of External Storage not bound to a user profile that a Workspace may use for safeguards data.

Her report should note that profile-bound storage is allowed without appearing in that array. `safeguards_storage` describes the state after the update and is included only when the organization is enabled for it.